**Briefing: Anthropic's meeting invitation for Google Cloud Next**

Anthropic published an invitation on claude.com under the heading "Meet with us at Google Cloud Next." The page sat in the contact-sales part of the site, at claude.com/contact-sales/google-next, and carried the title "Google Cloud Next: Elevate Your Cloud With Claude."

*The offer.* Readers were invited to meet with Anthropic's AI experts. The invitation was tied to one event, since the meetings were to take place during Google Cloud Next.

*The place.* Anthropic said that the meetings would be held at its dedicated meeting spaces.

*The subject.* The company planned to showcase Claude, and it named two things that it wanted to show. One was how Claude can enhance a visitor's business intelligence. The other was how Claude can accelerate end-to-end customer experiences.

*Whose claims these are.* Both benefits are Anthropic's own description of what it intended to present. They were written ahead of the meetings, as a statement of plans. The invitation put it this way: "We're excited to showcase how Claude can enhance your business intelligence and accelerate end-to-end customer experiences."